**Q: Our security team won't let us consent to multi-tenant apps from outside vendors. Does that rule out Claude for Outlook?**

No. Claude for Outlook, the add-in that brings Claude into your Outlook inbox and calendar, can use an application you register yourself. Create a single-tenant application in the Microsoft Entra admin center and configure the add-in to use it in place of Anthropic's multi-tenant application.

Data moves exactly the same way under both options, and the Microsoft Graph token that gives access to mail and calendar stays in the user's Outlook client either way. What changes is ownership: approval and Conditional Access policy sit entirely under an application that belongs to your organization.